**Which fields will I see in a Get Workspace Member response?**

I'm sketching out a small parser for the Claude API's Get Workspace Member result and would love to know what keys a successful reply contains before I start.

**Answer:** The example 200 response for Get Workspace Member (`GET /v1/organizations/workspaces/{workspace_id}/members/{user_id}`, a beta organization endpoint of the Claude API) is a JSON object with four fields:

```json
{
  "type": "workspace_member",
  "user_id": "user_01WxYzAbCdEfGhJkMnPqRsTu",
  "workspace_id": "wrkspc_01AbCdEfGhJkLmNpQrStUvWx",
  "workspace_role": "workspace_admin"
}
```

`type` appears as `"workspace_member"`. `user_id` and `workspace_id` identify the User and the Workspace, and `workspace_role` gives the role that the user has in that Workspace. All four values are strings in this sample, and the object as a whole is a `BetaWorkspaceMember`.